**Q: Is there a way to force-delete a read-only domain entry from a Claude Tag Bundle over the API?**

The Claude Tag API refuses both deletes and updates on a read-only domain entry. Either request fails with status `400`, the code `domain_read_only`, and this message, in which "Bundle Domain" means the domain entry:

```text
the Bundle Domain is read-only
```

Edit or remove the entry in claude.ai instead. Should the entry not be listed there, ask your Anthropic account team. If you automate cleanup of domain entries, have the job report this code to a person who can take one of those steps. The Claude Tag API is in beta and is available to Claude Enterprise organizations only.